Letting Claude execute commands in a persistent shell, in the environment where the developer's code runs, is covered by a built-in tool on Claude Platform. The application is responsible for running the shell itself; Anthropic contributes the schema, which is built into Claude, but doesn't run anything. The tool is named bash. It differs from the code execution server tool, which runs Python in a sandbox on Anthropic's infrastructure.